`violation["id"]` gives the position of a flagged message within the batch that was sent to Claude for content moderation. Because the value corresponds to that position, Python code can use it directly as an index into the original list of comments:

```python
for violation in response_obj["violations"]:
    print(user_comments[violation["id"]])
```

In this snippet, `response_obj` is Claude's parsed JSON assessment and `user_comments` is the list of messages that made up the batch.